**Worked example: renewing the Agent Proxy's listener certificate on a VM**

An operator runs Claude Code's self-hosted Agent Proxy on a Linux VM and needs to renew its listener certificate. The certificate can't be renewed alone. The script that creates the proxy's certificate authorities (the CA script) deletes the serving CA's key, so the serving CA has to be replaced along with the certificate.

She sets `DEST` in the script to a new folder, `/root/new-ca` in this example, and sets `PROXY_SAN` to the address that runners connect to. From the output she needs just three files: `serving-ca.crt`, `tls.crt`, and `tls.key`.

Before touching the proxy, she adds the new CA beside the old one on every runner and checks its fingerprint. She then replaces the running runners so that each one starts with both CAs. This step interrupts their sessions.

With every runner trusting the new CA, she copies the files as root, exactly once:

```bash
cp -a --backup=simple --suffix=-old \
  /root/new-ca/serving-ca.crt /root/new-ca/tls.crt /root/new-ca/tls.key \
  /etc/agent-proxy
```

Each previous file survives with `-old` added to its name, and a second run would overwrite those backups. She restarts the proxy with `sudo systemctl restart agent-proxy` and repeats the startup checks. Had they failed, she would have renamed each `-old` file over its replacement and restarted again.

She deletes `/root/new-ca`, which still contains private keys. Once a session has worked through the proxy, she also deletes the `-old` files and removes the old CA from the runners.